For months, a grants officer named Marcus worked in Claude for Government Web. After his agency gave him Claude Desktop, he began pasting old conversations into a document so he could refer to them later.

Claude Desktop has an import that copies chats and projects over from Claude for Government Web, and Marcus starts it from Settings, then Import and export. Two conditions apply before he begins: Claude Desktop must be up to date, and his work email in Claude Desktop must be the one he used on the web app. The import only copies. It also has a limit he should plan around: projects that other people shared with him do not come over, so the review project his colleague shared will not appear in Claude Desktop after the import.